So that the user "isn't left wondering" about the state-law checks behind a draft consent, the output includes a brief block titled "State-law notice" listing the points Claude confirmed and the points it flagged. Where the company has already recorded its own position on one of those questions in `~/.claude/plugins/config/claude-for-legal/corporate-legal/CLAUDE.md`, that position governs the draft, and Claude notes which legal backstop supports it. Both requirements come from Step 4 of the corporate-legal `/written-consent` skill in Anthropic's claude-for-legal repository.